**Q: We'd like Claude to follow the same guidance wherever a certain Claude Tag Bundle is available. Does that go in the description?**

Put it in `instructions`. The `description` field says what the Bundle is for, while `instructions` holds directions for Claude. It's an optional body parameter of the beta Create Bundle request, `POST /v1/organizations/claude_tag/bundles`, and its text is added to the instructions of every session that can use the Bundle (a named set of access for Claude in a Slack channel or workspace).

```json
{"display_name": "Support team", "instructions": "Keep answers short."}
```

The size limit is 10,000 bytes in UTF-8. A null or empty value leaves the Bundle with no instructions.